**CMEK region shows `failed`. Will it retry on its own, or do I need a brand-new key?**

It won't retry, and you don't necessarily need a new key. In Google-managed project data controls, the Claude API beta for Claude on Google Cloud's Agent Platform, a `failed` status under `cmek` (the customer-managed encryption key control) means the region gave up retrying validation before your configured key passed.

Read the status's `error` string to learn why the region cannot use the key. To start validation over, send the region a key again, and resending the same key is allowed. If the failed key was a replacement, `effective_external_key_id` shows the previous key, which the region still applies.